Left-border accents render inconsistently in docx-js, according to the S&P Global tear-sheet skill, so its Corporate Development (Corp Dev) template forbids them for the part that should look like the most important content on the page. Emphasis comes from type size: 9.5pt (`size: 19`), a little larger than standard body text. The bullets follow the global style config's indented block style at a 360 DXA left indent. The part formatted this way is Strategic Fit Analysis, which the template treats as the centerpiece of the tear sheet.